**Q: How does my action's code read or search the mailbox in the Claude Agent SDK email-agent demo?**

Use `context.emailAPI`. The handler of an action, the TypeScript function that runs on click, receives an `ActionContext`. This capabilities object is similar to the demo's `ListenerContext`, and it carries the `sessionId` along with `emailAPI`.

Five async methods read mail. `getInbox` takes optional `limit` and `includeRead` options. `searchEmails(criteria)` accepts an `EmailSearchCriteria`, `searchWithGmailQuery(query)` accepts a query string, and `getEmailsByIds(ids)` accepts an array of IDs. Those four resolve to `Email[]`. The fifth, `getEmailById(id)`, resolves to an `Email` or `null`, so check the result.

```typescript
const inbox = await context.emailAPI.getInbox({ limit: 10, includeRead: false });
const email = await context.emailAPI.getEmailById(params.emailId);
if (email === null) {
  return { success: false, message: "Email not found" };
}
```